# Troubleshooting `view` in a custom memory tool handler

These entries apply to an application that implements Claude's memory tool itself. The `view` command is the one that returns a directory listing or a file's contents.

**The handler reports a missing path on the very first call.** An initial `view` of `/memories` against an empty store should not be treated as a failure. The ready-made `BetaLocalFilesystemMemoryTool` in the Python and TypeScript SDKs is a pattern to follow: it creates the memory root ahead of Claude's first call, then answers with the list header and a single size-and-path line for the empty directory.

**The handler fails on a `.png` path.** The tool description that Claude receives says `view` can display `.jpg`, `.jpeg` and `.png` files. Requests for image paths are therefore something the handler should anticipate.

**The same long file is requested again with a line range.** According to that tool description, the text view is truncated for files over 16,000 characters, so ranged follow-up views are expected. Support the optional `view_range` field for text files:

```json
{
  "command": "view",
  "path": "/memories/notes.txt",
  "view_range": [200, -1]
}
```

**A range ending in `-1` returns nothing or raises an error.** The value `-1` marks the end of the file. The request above means every line from 200 to the last, whereas `[200, 250]` means only those lines.

**A huge file has no defined response.** Once a file has more than 999,999 lines, return `"File {path} exceeds maximum line limit of 999,999 lines."` with the real path filled in.